**Our SREs burn through their Claude allowance during big incidents. Should we just give the whole rotation permanently high caps?**

*We're on Claude Enterprise, and I'd rather not babysit limits at 3 a.m.*

There's a temporary alternative: use the Spend Limits API to raise a responder's spend cap when the incident starts, then roll it back once the incident closes. Gate the raise on your incident management system, for example by requiring a live incident ID with that member assigned to it.

The raise is a per-user override, written with `POST /v1/organizations/spend_limits`. It needs an Enterprise Admin API key with the `write:spend_limits` scope, and reading the current cap beforehand needs `read:spend_limits`. This API serves Claude Enterprise organizations only, not Claude Platform (Claude Console) organizations.